Yesterday the vineyard's harvest-tracking MCP server answered Claude normally. Today, after someone retyped the compose file from memory, each call fails with a 503.

Check the cloudflared command first. In a manual Docker Compose install of MCP tunnels on Claude Platform (research preview), meaning the flow without programmatic access, no ingress rules are pushed to cloudflared. The `--url` flag is what gives it a forwarding target. If the flag is missing, cloudflared has no route for incoming requests and returns a 503 for all of them.

The working service definition includes:

```yaml
cloudflared:
  command: tunnel --no-autoupdate run --url http://localhost:8080
  network_mode: "service:mcp-proxy"
```

Keep the `network_mode` line as well, since it is the reason `localhost:8080` reaches the proxy. Restore the flag, make sure `TUNNEL_TOKEN` is exported in the shell, and run `docker compose up -d`.